Whichever language a team picks for its Claude API client, among Python, TypeScript, Java, Go, Ruby, C#, PHP and Rust, Anthropic provides runnable sample programs for it. They are stored alongside the SDK in its GitHub repository, and the directory to look in is the same in all eight cases: `examples/`. Rust has the directory like the others, though without the refusal-fallback programs that the remaining seven include.